A Ruby application that wants to archive one of its Claude Managed Agents agents, and record when that happened, can do both with a single SDK call. The time appears on the response as `archived_at`. Pass the stored agent ID as a positional argument to the beta method `client.beta.agents.archive`.

```ruby
result = client.beta.agents.archive(agent.id)
puts result.archived_at.iso8601
```